Elias, a developer at a magazine, has two blocks of text to put on the newsroom's MCP server. One is the house style guide. The other is the request that editors send each Friday asking Claude for a list of next week's deadlines. Both are just text, and he can't decide how to offer them.

One question separates an MCP resource (data a person attaches) from an MCP prompt (a saved message a person sends): is the text the whole message? If it is, make it a prompt. If it goes along with a message the person writes, make it a resource.

The Friday request is complete on its own, so it becomes a prompt, sent with `/` in Claude Code. The style guide accompanies whatever an editor writes, so it becomes a resource, attached with `@` in Claude Code.